**Where an agent's model, tools, sub-agents and hooks come together**

Building an agent with the Claude Agent SDK for Python produces several separate pieces: tool servers, sub-agent definitions and hook matchers. These are combined with a model choice such as `"claude-sonnet-4-6"`, a system prompt, a list of allowed tools and a permission mode such as `"bypassPermissions"`. One object, later handed to `ClaudeSDKClient`, holds every one of these settings, and its class is `ClaudeAgentOptions`.

```python
options = ClaudeAgentOptions(
    model="claude-sonnet-4-6",
    system_prompt="You are ...",
    permission_mode="bypassPermissions",
    mcp_servers={"myserver": my_server},
    allowed_tools=["mcp__myserver__tool_name", "Task"],
    agents={"researcher": researcher},
    hooks={"UserPromptSubmit": [matcher]},
)
```